# Decision guide: when to run `/code-review` in Claude Code, and what to do with the results

`/code-review` is the Claude Code command that reviews a change in a clean context and reports findings. It counts against your usage like any other task, so save it for changes that deserve a second look. It works in the background for anywhere from seconds to a few minutes, and the findings appear in your conversation once it finishes.

## How closely should this change be reviewed?

| Situation | Review to use |
|---|---|
| Simple one-line change | Often just a quick glance at the diff (the lines removed and added) |
| Bigger than you can hold in your head | Human review and Claude review |
| Touches something sensitive or does something destructive | Human review and Claude review |
| About to be handed to a teammate | Human review and Claude review |

## What should happen to this finding?

| The finding is... | Pile | Action |
|---|---|---|
| A real problem that matters | Fix now | It must be fixed |
| Hard to verify, or seems off | Ask why | Have Claude check again, because a reviewer reading changes cold can also miss things |
| Real but small or inconsequential | Leave it | It can often be batched with other fixes in one future session |

## Has this finding come up before?

If the reviewer has flagged the same issue a few times, consider writing a rule about it in CLAUDE.md, the file that Claude reads at the start of every session.